The team behind a trip-planning app noticed that its agent reordered an itinerary after asking a stronger model for guidance. One engineer spent an afternoon searching the event stream for the step-by-step reasoning that the stronger model did before it answered.

That reasoning is not in the stream. In Claude Managed Agents (beta), the consulted model is called an advisor, set in the agent's `multiagent` block, and an advisor's thinking is never surfaced to the client. This holds for both delivery styles. A plaintext advisor such as `claude-opus-4-8` delivers its advice as readable text, and a redacted advisor such as Claude Opus 5.6 delivers `[{"type": "redacted"}]`, but neither exposes thinking.

What the engineer can log is the `agent.thread_message_received` event that carries the advice to the primary thread. Switching to a plaintext advisor, where the model pairing allows it, reveals the advice text only.